A newsroom's headline-suggestion service gets Okta tokens for more than one destination. Its developer wants the Claude API to accept only tokens meant for Anthropic and to turn away any that were issued for something else.

The audience check in Workload Identity Federation handles this. A federation rule states which Okta JWTs can be exchanged for an Anthropic access token, and a token's `aud` claim names its intended audience. On the Okta custom authorization server, the audience is set to `https://api.anthropic.com`, the fixed value against which Anthropic validates `aud`. The rule's `match` block should carry the same value:

```json
{
  "match": {
    "subject_prefix": "0oa1b2c3d4e5f6g7h8i9",
    "audience": "https://api.anthropic.com"
  }
}
```

Matching `audience` to the value configured on the authorization server makes Anthropic reject tokens issued for a different audience. The `subject_prefix` line pins the service app's Client ID.